Bedtime stories in a children's tablet app are streamed from `claude-opus-5-6` so that reading can begin at once. The designer wants a closing animation chosen by how the story ended, so the backend has to learn why Claude stopped.

With the Anthropic Python SDK, the Claude Messages API stream is opened in a `with` block and its events are looped over. Only the `message_delta` event provides `stop_reason`, so the code filters on that type and checks that a value is present before using it:

```python
import anthropic

client = anthropic.Anthropic()

with client.messages.stream(
    model="claude-opus-5-6",
    max_tokens=1024,
    messages=[{"role": "user", "content": "Tell a story about a sleepy otter."}],
) as stream:
    for event in stream:
        if event.type == "message_delta":
            stop_reason = event.delta.stop_reason
            if stop_reason:
                print(f"Stream ended with: {stop_reason}")
```

A value of `end_turn` marks a natural finish, while `max_tokens` means the 1,024-token limit was reached.